**Q: I keep seeing "federation issuer" in our Anthropic organization setup and honestly don't know what it's for. Is it a kind of API key?**

It isn't a key. In the Claude API, a `FederationIssuer` object is a record of an external identity provider (IdP) that your organization trusts for the RFC 7523 jwt-bearer grant. It describes a registered OIDC provider, and its `issuer_url` has to be identical to the `iss` claim in the JWT.

You can inspect one with `GET /v1/organizations/federation_issuers/{federation_issuer_id}`, passing its `fdis_...` ID. That request requires an OAuth access token with the `org:admin` scope and does not accept Admin API keys.